An IT administrator at a metalworking company gets a request from the maintenance team: they want Claude to reach the shop's machine data. Before approving it, she asks two questions. What has to be in place first, and what decides how far each person's access extends?

For the IronFlock connector in the Claude marketplace, two things are required: an IronFlock account and an API key. Both must be in place for the team to use it.

On her second question, the listing states that "Access is governed by scoped API keys and existing IronFlock user permissions." Two controls therefore apply. One is the scope attached to the key, and the other is the set of permissions that users already hold in IronFlock. She can answer the maintenance team by checking that they have accounts, keys with a suitable scope and the right permissions.